**`BetaFallbackState` lives in memory**

`BetaFallbackState`, the object in which the Claude SDKs' client-side fallback middleware (beta) notes which fallback entry took over after a refusal, is never persisted for you. To reuse it in another process, save its index and apply that value to a fresh state. In Python:

```python
saved = state.index            # store this value

restored = BetaFallbackState()
restored.index = saved
```

That index is a position in the fallback list. If the restored state is used with a shorter list, an error is raised.